**How many tags fit on a project, in a request and in an organization**

A project can hold at most 16 tags once a request completes, and tags that belong to archived tag keys still take up room in that total. One request to set tags may name up to 64 tag keys, with removals counted. Across a whole organization, 64 tag keys can be active, and the list for any single key can hold 250,000 active values. These figures are the limits for project tags in the Claude Admin API, where the feature is in beta.